Since the Claude Files API has left beta, managing stored files from TypeScript takes only a recent enough SDK and a supported platform. The version floor is 0.119.0 of `@anthropic-ai/sdk`. The platforms that are excluded are Amazon Bedrock and Google Vertex AI. With those conditions met, listing, metadata lookup, deletion and download go through `client.files` as `list`, `retrieveMetadata`, `delete` and `download`, and the `files-api-2025-04-14` header is not sent.

```typescript
const meta = await client.files.retrieveMetadata("file_011CNha8iCJcU1wXNR6q4V8w");
```